**Comparison: What Changes and What Stays Fixed Across Tiers in an OpenSciEd Lesson**

When the use of the OpenSciEd (OSE) curriculum is confirmed, the science reference of Anthropic's `k12-lesson-differentiation` skill adds three non-negotiable elements for all tiers: a class consensus model, a driving question board (DQB) and a consistent CER (claim, evidence, reasoning) structure.

| Element | Below | At | Above |
|---|---|---|---|
| Consensus model (all tiers contribute and revise) | Partial model template | Blank model | Extend the model to account for an additional case |
| CER frame support | Sentence support | Prompt only | Counter-argument + rebuttal added |
| Driving question board | Add to and reference it | Add to and reference it | Add to and reference it |

Other parts of the lesson are common to all tiers, whether or not OSE is in use.

- **Phenomenon, investigation and core explanation task.** Rule R6 holds these constant, including materials and procedure. The integrated lesson plan presents them once under "ALL STUDENTS," and tier blocks list only scaffolds, conferring prompts and extension rather than repeating the investigation text.
- **Anchor activity.** One standard-aligned extension for early finishers, stored student-facing in `shared.anchor_activity`, is printed on all three worksheets and at the end of the plan. It must demand the foregrounded science and engineering practice (SEP) and cannot be busywork; a version that lives only as a plan description is a failure.
- **Closing reflection.** Every worksheet ends with "What are you still wondering about?" The prompt is kept in `shared.reflect_prompt` and named in each tier's Worksheet tasks line in the plan, since a printed task the plan never mentions is a failure.